Subscribers in the US on Claude's Pro, Max, and Ultra plans were the group Anthropic named for a beta rollout that it said would begin in the week of November 5, 2026. The beta covered a way to get answers about money from connected bank and card accounts, and Anthropic introduced it that day under the name Personal Finance in Claude.